Two credentials already exist at a language-tutoring startup, and a developer adding a Claude security summary to the team's morning report is unsure whether a third is needed. One Compliance Access Key holds `read:org_audit`, and the other holds `read:compliance_org_data`.

Either scope is enough. The Security posture endpoint of the Claude Compliance API, which returns the current results of most of an organization's security controls, accepts a Compliance Access Key with `read:compliance_org_data` or with `read:org_audit`. It does not need both.

Coverage is the other condition: the key must cover the organization whose `uuid` appears in `/v1/compliance/organizations/{organization_id}/security_posture`. A key for the parent organization can name any linked organization, while a key for a single organization can name only that one. The developer picks whichever existing key covers the target organization and sends it in the `x-api-key` header.